Priya runs a small bakery's ordering site and asked Claude Code to tidy the checkout form. Three files changed, the page now looks worse, and she has been copying whole folders to her desktop before each request so that she can go back.

For edits that Claude makes, Claude Code's checkpointing already gives her a way back. It automatically tracks Claude's file edits as she works. A checkpoint is a restore point for the files Claude edits.

To undo the edits, she types this in the session:

```
/rewind
```

The alias `/undo` does the same thing. Either command opens the rewind menu, which lists the prompts she sent. She selects the prompt about the checkout form and chooses a restore action. A file that only Bash commands changed isn't tracked, so version control such as Git is the way to revert those.